**Worked Example: Joining a Session and Showing Video with the Zoom Video SDK for Web**

This example follows the quick start in the `video-sdk/web` skill of the partner-built Zoom plugin for Claude. The Zoom Video SDK for Web builds custom video sessions in the browser, and the recommended way to install it is through npm with `npm install @zoom/videosdk`.

```javascript
import ZoomVideo from '@zoom/videosdk';
import { VideoQuality } from '@zoom/videosdk';

const client = ZoomVideo.createClient();
await client.init('en-US', 'Global', { patchJsMedia: true });
await client.join(topic, signature, userName, password);

const stream = client.getMediaStream();
await stream.startVideo();
await stream.startAudio();

const videoElement = await stream.attachVideo(userId, VideoQuality.Video_360P);
document.getElementById('video-container').appendChild(videoElement);
```

`ZoomVideo.createClient()` produces a singleton, so calling it again gives back the same instance. The client is initialized with `init` and then joins the session with a topic, a signature, a user name and a password.

The position of `client.getMediaStream()` matters. The skill marks it as critical: the call belongs after `client.join()` has completed. If the line were moved above the join, `stream` would be undefined.

Once the stream exists, `startVideo()` and `startAudio()` start the camera and microphone. Displaying the picture takes one more step. `attachVideo()` returns a video element for the given `userId` at the chosen quality, here `VideoQuality.Video_360P`, and the code appends that element to the container whose id is `video-container`. The skill says to use `attachVideo()` for this job and not `renderVideo()`, which is deprecated.